To keep advanced capabilities in the hands of defenders, Anthropic restricts who can use Claude Mythos 5.2 in AWS GovCloud (US). Its November 30, 2026 announcement set two conditions: the organization has to be verified, and it has to satisfy additional eligibility requirements. Applying does not guarantee access, because some applicants will not qualify. Verification takes place through Anthropic's Cyber Verification Program, abbreviated CVP.